# Reference: Tools in the Perspective AI Connector

The Perspective AI connector in the Claude marketplace lets Claude design and field AI-moderated interviews with a company's customers, then read the resulting themes and the transcripts behind them. The aim is to learn why customers subscribe, stay or cancel. A tool is a named operation that Claude can call through the connector. The marketplace listing gives the tool names, which are grouped here by prefix.

**Tools beginning with `perspective_` (nine)**

```
perspective_await_job
perspective_create
perspective_get
perspective_get_conversation
perspective_get_conversations
perspective_get_embed_options
perspective_get_preview_link
perspective_get_stats
perspective_import_conversation
```

Two names in this group differ by a single letter: `perspective_get_conversation` is singular and `perspective_get_conversations` is plural.

**Automation tools (five)**

```
automation_create
automation_delete
automation_list
automation_test
automation_update
```

**Conversation tools (three)**

```
conversations_data_analysis
conversations_explorer
conversations_search
```

The prefix for this group is the plural `conversations_`, whereas the automation group uses the singular `automation_`.

**Other listed tools (seven)**

```
agent_template_get
agent_template_search
campaign_get
integration_manage
onboarding_start
participant_invite
participant_search
```

Within this last group, two prefixes come in pairs. `agent_template_` has a get tool and a search tool, and `participant_` has an invite tool and a search tool. The remaining three, `campaign_get`, `integration_manage` and `onboarding_start`, are each the only listed tool with their prefix.